Rockhopper MCP lets an AI assistant search a team's enrolled files, meaning the files added to its Rockhopper workspace. The search can run on file name, comment text or version notes. After finding what it needs, the assistant can cite the specific version, change or comment it is drawing from, as Rockhopper explains in its Claude marketplace listing.